**Hey, we mostly use Sonnet and Haiku. Which of those let us pick where inference happens?**

Five of them. Data residency, set through the `inference_geo` parameter with `"us"` or `"global"`, is available for Claude Sonnet 5.6, Sonnet 5.5, Sonnet 5 and Sonnet 4.6, plus Claude Haiku 5.5. Haiku 5.5 is the only Haiku model with support.

Those five are covered on the Claude API, Claude Platform on AWS, and Claude Models on Google Cloud (Anthropic managed). If you call a model older than the Claude 4.6 generation, leave the parameter out, since including it returns a 400 error.

One pricing detail for Haiku users: US-only inference costs 1.1x the standard rate, and on Claude Haiku 5.5 that multiplier also applies to the higher prices for prompts over 100,000 tokens.